**Questions and answers on the web tools in the `anthropic_beta_agent` data source**

These questions concern `anthropic_beta_agent`, the data source in the Anthropic Terraform provider (public beta) that retrieves a Claude Managed Agents agent. Paths begin at `tools.agent_toolset_20260401.configs`, and all the attributes mentioned are read-only.

*Which options does `web_fetch.url_sources.user_input` have?*

It has two: `all` and `none`.

*Is that the same as the other blocks under `url_sources`?*

No. `client_tool_results` and `server_tool_results` each have four options, because they add `only` and `except` to `all` and `none`. Those two extra options carry a `tools` list that names the tools whose results do, or do not, contribute. The `user_input` block has neither of them.

*Where does the data source report a location for web search?*

The location is in `web_search.user_location`. It is an approximate user location, and its purpose is the localization of search results.

*What fields does that location contain?*

There are four, all of type String: `city`, `country`, `region` and `timezone`.

*How is the country written?*

`country` is an ISO 3166-1 code of two letters, in uppercase.

*What does a timezone value look like?*

`timezone` is an IANA timezone identifier. "America/Los_Angeles" is an example of one.

*Are `city` and `region` codes too?*

They are names. `city` holds a city name, and `region` holds the name of a region or a state.